**`/update-config` and hooks in Claude Code 2.1.359**

`/update-config` began listing every hook event in Claude Code 2.1.359, released January 5, 2027. Alongside each event it gives the input fields, and it also covers what each exit code does. The change was reported as an improvement to the hooks that Claude writes for you in Claude Code.